**`usage` object in Get Token Usage By Dimension**

`usage` holds the metrics of each row returned by Get Token Usage By Dimension, the beta Claude API endpoint `GET /v1/organizations/analytics/usage`. It counts uncached input, cache reads, cache creation (split into two fields), output tokens, total tokens, requests and web search requests. `requests` can be null, and for sandbox or code-execution events it counts execution spans rather than HTTP requests.

```json
"usage": {
  "cache_creation": {
    "ephemeral_1h_input_tokens": 0,
    "ephemeral_5m_input_tokens": 0
  },
  "cache_read_input_tokens": 3200000,
  "output_tokens": 891000,
  "requests": 128,
  "server_tool_use": {
    "web_search_requests": 10
  },
  "total_tokens": 5375500,
  "uncached_input_tokens": 1284500
}
```